A volunteer developer for a birdwatching club has built a small service that lets Claude look up sightings. She plans to host it publicly with no login, and she wonders whether anyone has written down how to stop strangers from hammering it.

Anthropic's `mcp-server-dev` plugin, in the GitHub repository anthropics/claude-plugins-official, covers this case. Its `build-mcp-app` skill, which adds interactive UI widgets rendered inline in chat, ships a reference file named `abuse-protection.md`. The file deals with protecting authless hosted MCP servers, meaning servers that accept requests with no token. It lives at:

```
plugins/mcp-server-dev/skills/build-mcp-app/references/abuse-protection.md
```

There she will find guidance on why such servers lack a per-user identity, how to tier rate limits by IP range, how to set `trust proxy`, when to allowlist Anthropic's IPs, and why to cache upstream responses.